Claude Fable 5.2 shows a few behavior differences that appear without any code change, so prompts carried over from earlier models need a review. Style rules are one item to check. Claude Fable 5.2 follows them closely, which means that a hard limit on sentence length in a prompt can make the model's prose choppy.